Three people have edited the prompt of an online-course platform's refund assistant over the past year, each adding rules without reading the others. The current maintainer suspects that some rules cancel each other but keeps missing them on rereads.

The `prompt-audit` command of the Claude API skill, run in Claude Code as `/claude-api prompt-audit`, can surface such clashes. In an example run on a support-desk prompt for Claude Opus 5, it found two live contradictions. Line 15 said to confirm before every refund, while line 17 said to process every eligible refund immediately. Line 19 asked for a complete recap and also a three-sentence maximum.

Such conflicts deserve a fix: in Anthropic's support-desk evaluation, removing contradictory rules restored accuracy on Claude Opus 5. The command proposes its edits as a diff for the maintainer to review.